The finance lead for a market-research agent notices that output tokens have risen since the team changed how long sessions on Claude Fable 5.2 handle their history. The agent cuts its oldest turns on a rolling basis, and the team had opted to let the API discard reasoning that no longer fits. They expected this to be free.

It is only partly free. With preserved thinking on the Claude API, truncation invalidates the `thinking` blocks after the edit, and `drop_block` removes them in place of returning a 400 error. Dropped blocks are not billed. However, Claude Fable 5.2 then re-creates the reasoning it can no longer read, and that can increase output tokens. Rolling truncation recurs in every conversation long enough to reach it, so the team should measure the drops per conversation and weigh the output-token cost before deciding to keep the arrangement.